Noor, a QA tester, can open Claude Code and start a session, but a problem from setup persists after she has tried the troubleshooting fixes. She wants to report it and has been drafting an email without knowing where to send it.

Since a session starts for her, she can report the problem from inside Claude Code by typing this at its prompt:

```
/feedback
```

The condition is being able to start a session, because `/feedback` is a command used within Claude Code. Someone whose install never gets that far can instead check or open an issue at https://github.com/anthropics/claude-code/issues. A problem with the account itself, like a login loop, belongs with Anthropic support.